**Q: A feature's Availability section says "Amazon Bedrock". Is that the mantle endpoint or something else?**

It's the mantle endpoint. The Availability section on a Claude Platform feature's page uses the name "Amazon Bedrock" for `bedrock-mantle`, the endpoint where Claude in Amazon Bedrock serves the Messages API at `/anthropic/v1/messages`.

That gives you a short routine for any feature whose status on `bedrock-mantle` you don't know. Open the Features overview, find the feature and go to its page, then read the Availability section and look at what it says for Amazon Bedrock. Search for that name, because it is how the Availability section labels this endpoint.